Cloud scheduled tasks in Claude Code are scheduled and triggered runs. Each run executes as a cloud session, meaning a Claude Code session on cloud infrastructure. This makes cloud scheduled tasks one of the ways a cloud session gets started, next to the browser at claude.ai/code, the **Code** tab in the Claude mobile app, the Desktop app, and `claude --cloud` in the terminal.